**Writing stream handlers for the Claude API in both C# and Go. Is there a separate exception for each kind of mid-stream error?**

Each SDK uses a single general type for all error events, which are the errors that the API sends after a stream has started. In C# it's `AnthropicSseException`, and in Go it's `*anthropic.Error`. The equivalents in other languages are:

- Python: `APIStatusError`
- TypeScript: `APIError`
- Java: `SseException`
- PHP: `APIStatusException`
- Rust: `StreamError::Event`

Since the type is the same whatever the cause, catch it and then inspect `error.type` for a value such as `overloaded_error`. The HTTP status won't help, because it is the stream's 200 or is missing. A dropped connection is a separate case: no error event arrives, so it needs its own handling. These patterns need the latest SDK version.